**From thousands of tokens to hundreds with few cut-offs**

On Anthropic's hard reasoning benchmark, uncapped advice averaged about 4,200 to 5,900 tokens, yet a limit of 2048 truncated roughly 0% of calls. Plain cutting would not give that result. The explanation is that the server tells the advisor model how many tokens remain, and the advisor sizes its answer accordingly. At the 1024 minimum, around 10% of calls still ran out. The setting responsible is `max_tokens` on the definition of the beta advisor tool (`advisor_20260301`) in the Claude Messages API.